**Worked Example: A Purchasing-Side Playbook Session**

Suppose an in-house lawyer runs the cold-start-interview skill from Anthropic's commercial-legal plugin (claude-for-legal repository), chooses purchasing-side in Part 1, and has no written playbook of contract positions.

**Voice.** The skill requires Claude to frame Part 2 around what the company accepts from counterparties. The liability question takes the form "what cap do we accept from vendors", and the sales-side wording "what cap do we offer" is never mixed in.

**Core terms.** The lawyer is asked for a standard cap, accepted carveouts and past walk-aways, with confidentiality, IP indemnity and gross negligence offered as typical carveouts to confirm. Indemnification follows: mutual or one-way from vendors, IP infringement indemnity as must-have or nice-to-have, and any categorical refusals. Data protection questions ask whose data processing agreement governs, whether SOC 2 applies to all vendors or only those touching customer data, and whether subprocessor rights block or merely notify.

**AI/ML training rights.** Here the lawyer says "Hard no across the board." The skill treats that as valid but requires seven explicit hard nos, one per dimension, recorded under `## AI/ML training rights` in the practice profile, the plugin's configuration file. The strict options on offer include a hard no on explicit training grants and these six:

- refusing implicit grants through an incorporated privacy policy if it can change unilaterally
- a named anonymization standard, GDPR Recital 26 or HIPAA Safe Harbor, in place of an undefined "anonymized"
- a competitive-isolation commitment when the vendor serves competitors
- an opt-out spanning all AI uses and surviving renewals and terms-of-service updates
- customer ownership of outputs, as opposed to vendor retention of them as training examples
- vendor disclosure of EU AI Act, FTC §5 and state AI law exposure